**Q: Say I get my CoCounsel Legal report on California non-competes and then want to ask more about the same topic. Claude should continue the existing research session instead of starting over, correct?**

Correct. For a follow-up question on the same topic, the `cocounsel-legal:deep-research` skill tells Claude to use `follow_up_deep_research` with the same `conversation_id` rather than starting a fresh research session. The `conversation_id` is the identifier returned when the original Westlaw Deep Research run began. Claude is told to save it and not to show it to you, so you simply ask your next question in the same conversation.

The plugin's README offers an example: after researching how California courts have treated executive non-competes since 2020, a user asks how Texas law differs for the same period.